A language school gives every new tutor a practice assistant, created by a Go onboarding job. Its developer worries that the client library's automatic retries could leave a tutor with two assistants after a network hiccup.

The Anthropic Go SDK for the Claude API guards against this. Some create methods, including `client.Beta.Agents.New()` in the beta namespace, get a narrower retry policy than ordinary calls such as `client.Messages.New()`. The SDK repeats them in exactly two situations. One is a 429 Too Many Requests response from the API. The other is a failure to connect, where the request never left the client. In either situation the API did not process anything, so sending the request again cannot produce a second resource. The onboarding job needs no extra code to get this behavior: the SDK applies it to those create methods itself.